Run a sentiment analysis tool on the start of a conversation with a Claude support chatbot, run it again on the end, and compare the two readings. Sentiment should hold steady or improve in 90 percent of interactions, which is the goal for sentiment maintenance. Customers can also be asked directly, usually in a survey that follows the interaction. A result of 4 out of 5 or higher meets the goal for that second business-impact metric, the customer satisfaction score (CSAT).